**`SharingStatus`: begin, end and view values**

`SharingStatus` is the Zoom Meeting SDK enum that describes screen sharing state, as listed in the Windows guide of the Zoom plugin in anthropics/knowledge-work-plugins. Its first five values cover who is sharing. `Sharing_Self_Send_Begin` and `Sharing_Self_Send_End` mean you started or stopped sharing. `Sharing_Other_Share_Begin` and `Sharing_Other_Share_End` mean someone else did. `Sharing_View_Other_Sharing` means you are viewing someone's share.

```cpp
Sharing_Self_Send_Begin,     // You started sharing
Sharing_Self_Send_End,       // You stopped sharing
Sharing_Other_Share_Begin,   // Someone else started sharing
Sharing_Other_Share_End,     // Someone else stopped sharing
Sharing_View_Other_Sharing,  // Viewing someone's share
```